When a Claude Enterprise organization writes Claude Code managed settings for an RBAC Group and no member's settings change afterward, one explanation is the mode the organization is in. Group-level writes through the beta Claude Code Managed Settings API leave every member's settings as they are until the organization switches to `rbac_groups` mode. The mode in which such writes have no effect on members is called `organization` mode.